**I keep hearing that AI helps security teams patch faster. But doesn't it help the attackers just as surely? Curious what Anthropic's position is.**

Yes, Anthropic's guide "Zero Trust for AI agents" says both sides speed up. Defenders who adopt frontier AI tools find and fix bugs faster. Attackers move faster too, and the guide names two routes for that. They can adopt the same tools themselves. Or they can simply wait for defenders to release patches and then reverse-engineer those patches into exploits. The second route means that the fixes defenders produce can become raw material for attacks, so faster defensive work does not leave attackers standing still.